A negative test of a Keycloak realm breaks one setting on purpose to confirm that a self-hosted Claude Managed Agents deployment's tool call then fails as expected. The realm is the one that accepts the deployment's workload authorization grants. Each test has three moves: make the change, have the test agent call a tool, and undo the change. Once the change is undone, the same call must work. Every call requires a new session and a vault credential that has every scope.